**Do "encouraged" uses of Claude come with conditions?**

*If our nonprofit's policy marks something as encouraged, can staff just send out whatever Claude writes?*

Not under Claude Academy's example nonprofit AI policy, written for Team and Enterprise plans. There, "encouraged" means everyday work done in your organization's Claude account, and two standing rules apply to all of it. First, a person reviews anything before it goes outside the organization, so a donor appeal drafted with Claude is read by a staff member before it's sent. Second, staff leave out names and identifiers when the task doesn't need them. The account matters too: the same example policy doesn't permit using a personal Claude account for work the policy covers.